**An overnight job that looks frozen**

Fatima leaves a translation agent running overnight with nobody watching. Some mornings the log showed hours of silence, and she could not tell whether the job had hung or was waiting for her allowance to come back.

Her app uses the Claude Agent SDK for TypeScript in unattended retry mode, the mode tied to `CLAUDE_CODE_RETRY_WATCHDOG`. Version 0.3.348 added a `usage_limit` field to `SDKAPIRetryMessage`, the SDK's API retry message. The field contains `rate_limit_type` and `resets_at`, and it is sent while unattended retry mode waits for a usage limit to reset.

Fatima's logger now looks for `usage_limit` on retry messages and writes a line with the limit type and the reset time. Her alerting treats that state as waiting rather than as a hang. The field belongs to unattended retry mode, so she keeps that mode on for the overnight runs.